Kwame's admin script logs only status numbers. When an edit to a bot identity fails with 403, the log tells him nothing more, and he wants the script to record a specific reason.

For the Claude API's Update Service Account endpoint, `POST /v1/organizations/service_accounts/{service_account_id}`, the listed error code is `sandbox_egress_restricted`, which comes with HTTP status 403. The code is the value of `error.details.error_code` in the response body, so Kwame parses the JSON and logs that field next to the status.

He also keeps a fallback branch, because the endpoint can return the Claude API's general HTTP errors like any other method. One more case deserves its own message in the log: trying to update an archived service account returns 400.